Rashid built a helper that gives his own AI application access to a parts catalog on his workstation. Forty mechanics at the repair chain now want the same access, and he has to decide whether the current setup fits.

In the Model Context Protocol (MCP), the typical number of clients differs by transport, the channel that carries messages. A local MCP server using the STDIO transport typically serves a single MCP client, the component that holds the connection for an AI application. A remote MCP server using the Streamable HTTP transport typically serves many clients. These are typical patterns rather than fixed limits. For his own use, Rashid's local STDIO server matches the first pattern. To let many mechanics' applications share one catalog server, he should run it remotely over Streamable HTTP.